"Triage failed build" is the example pipeline step in the CI/CD play of Anthropic's AI-native SDLC playbook. It runs only on `if: failure()`, calls `claude -p` to run Claude Code non-interactively, and appends the result to triage.md:

```yaml
- name: Triage failed build
  if: failure()
  run: >
    claude -p "Read the build log at out/build.log. Identify the most
    likely cause, say whether the failure looks flaky or real, and write a
    three-line summary for the PR thread." >> triage.md
```

The step illustrates the playbook's first instruction to the platform engineer, which is to begin with read-only judgment steps such as triaging a failed build, summarizing a flaky test or drafting the changelog.